Bird, a communications plugin in the Claude marketplace, explains its purpose with one claim: "Every agent eventually has to reach a human." Its listing backs the claim with five examples of what an AI agent may need to do: verify a sign-up, confirm an order, chase an invoice, answer an inbox and place a call. Bird says that once it is connected, Claude carries out these tasks for real.